"You manage" is the Enterprise Frontier Safeguards zero data retention (EFS ZDR) option in which the company building on Claude stores safety data and reviews Safety Cases on its customers' behalf. A Safety Case is a potential risk flagged by Anthropic's automated safety monitoring. The arrangement means less setup for each customer. The company's team can access the flagged inputs and outputs, and it is the company that has EFS ZDR under this option.